# Plugin versions in the Claude Enterprise Plugins API

The Plugins API manages the plugins of a Claude Enterprise organization through an Enterprise Admin API key. It is unavailable to Claude Platform (Claude Console) organizations and to organizations with HIPAA readiness enabled.

Each upload of a plugin's files is recorded as a plugin version. A version is an immutable snapshot of the files from one upload. Its object has the type `plugin_version`, and its ID begins with `pluginver_`.

## What a version object holds

The plugin object describes its served version, the one that members receive, through six fields: `display_name`, `description`, `manifest_version`, `content_scan`, `components` and `reach`. A version object carries the same six fields, with values that describe that particular version. Two more are added. `release_notes` holds the text supplied with the upload, which claude.ai displays in its version history. `created_by` records who uploaded the version.

## Reading the history

`GET /v1/organizations/plugins/{plugin_id}/versions` returns the history and requires the `read:plugins` scope. Results are sorted by `created_at` descending, which puts the version named by the plugin's `latest_version_id` first. The `limit` parameter accepts values from 1 to 1,000.

## Addressing one version

Endpoints with a `{version}` path segment separate a malformed value from an unknown one. A value that lacks the `pluginver_` prefix returns `400`. A value that has the prefix but identifies no version of that plugin returns `404`.

The literal `latest` is the one exception to the prefix rule, and only on endpoints that accept it. `GET /v1/organizations/plugins/{plugin_id}/versions/latest` is valid. The download endpoint, `GET /v1/organizations/plugins/{plugin_id}/versions/{version}/content`, needs a version ID.